**Q: We run on Claude Platform on AWS. Anything different about giving an `anthropic_beta_workspace` our own KMS key there?**

Several rules are specific to that platform. In the Anthropic Terraform provider, the `external_key_id` argument attaches a customer-managed encryption key to the workspace, and on Claude Platform on AWS its value for an AWS KMS key is the key's ARN. Your organization's own key must be a single-Region key in the same Region as the workspace. If that key lives outside the workspace's AWS account, it can be attached only by updating an active workspace.

The key is also validated against the workspace at the moment it is attached on that platform, so a problem in the key policy is reported as an error on the request that attaches it.